Dana manages product at a mid-sized software company. Her implementation engineers use a homegrown tool to speed up client rollouts, and she wonders whether a tool like that can become something clients use themselves.

Cresta, a customer experience AI company, took that path with Conductor, its agent builder built on the Claude Agent SDK. Conductor began as an internal tool for Cresta's forward-deployed team, the people supporting customer deployments. That period taught the team three things: which development tasks could become repeatable, where context mattered most, and what builders needed to inspect along the way. Conductor's success in this internal work gave Cresta the confidence to offer the same capabilities to customers and partners.

Dana can follow the same order by running her tool internally, recording those three findings, and extending it to clients once it has proven itself there.